For a bug ticket, a developer on a camping-gear advisor needs a clean transcript: the shopper's question and the agent's answer, with no surrounding JSON. So far he has been retyping them.

Once the agent has replied, the `ant` CLI can print a Claude Managed Agents conversation as plain text:

```bash
ant beta:sessions:events list \
  --session-id session_01JZCh78XvmxJjiXVy3oSi7K \
  --type user.message \
  --type agent.message \
  --transform 'content.0.text' \
  --raw-output \
  --format auto
```

Each `--type` names an event type to include. `--transform 'content.0.text'` picks the text of each message's first block, `--raw-output` removes the quotes, and `--format auto` overrides the interactive explorer that list commands open by default in a terminal. The user's message prints first, followed by the agent's reply.

Because the transform selects only the first content block, any later blocks of a message do not appear in the transcript.